Closing an Italian building site involves a list with a separate line for every document, among them the declarations of conformity for the impianti (building systems) and the agibilità together with its attachments. The contractor and the direttore dei lavori, or works director, are the ones who maintain such a list. According to its Claude marketplace entry, the Plintify plugin brings this closure list into Claude through a skill called chiusura-cantiere.